System reminders, the context messages Claude Code adds to a conversation, carry several kinds of content to Claude:

- your CLAUDE.md files
- the instructions of your output style
- text that a hook returns as `additionalContext`
- the list of available skills
- a note that a file Claude edited earlier has since changed on disk
- the attribution lines for commits and pull requests